A consultant wants to pick up a Claude Code session he began earlier in a special mode, but he is now working where that mode is switched off. He remembers such attempts being turned down and has been starting fresh conversations instead.

The session was a Code Mode session, and Claude Code 2.1.339 (December 7, 2026) changed what happens when you resume one where Code Mode is off. Instead of being refused, the session usually moves to the ordinary tools. He can try resuming rather than starting over.

Two cautions apply. The move is for good, so he should not treat it as a temporary switch; if he wants the session to stay in Code Mode, he should resume it where Code Mode is on. And the move happens usually, not always.